A developer builds a shift scheduling tool on Claude Opus 4.8 and expects the model to think through staffing constraints before it answers. The requests contain a model, a prompt and nothing about thinking, and the developer is puzzled that no thinking takes place.

On Claude Opus 4.8, thinking is off unless the request explicitly turns it on. The mode to enable is adaptive thinking, and the setting is:

```text
thinking: {type: "adaptive"}
```

A request to Claude Opus 4.8 that omits this setting runs with thinking off, which accounts for what the developer saw. Once the setting is present, how often thinking triggers is steerable through the prompt. If the scheduling tool later thinks more often than the developer would like, added guidance can steer that, and the effect of the change on performance should be measured.